**What should the human-readable output of an MCP tool look like? Right now I'm dumping raw IDs and timestamps and it's ugly.**

Use the Markdown response format described in the best practices reference of Anthropic's mcp-builder skill (anthropics/skills on GitHub). It is selected with `response_format="markdown"` and is typically the default. The output should use headers, lists and formatting for clarity, and timestamps should be converted into a human-readable form. Rather than bare IDs, show display names with the ID in parentheses. Verbose metadata is left out of Markdown output; the full set of fields and metadata belongs in the JSON format, which is meant for programmatic processing.